Grant deadlines keep Olu, a fundraiser at a small theater, working with Claude in long stretches, and in past seasons he ran into his subscription's cap partway through an afternoon. He asks whether anything has changed for paying users like him.

The cap in question is the five-hour usage limit. With the Claude Opus 5.5 release, Anthropic raised five-hour usage limits on four kinds of plan: Pro, Max, Team, and seat-based Enterprise. Olu can answer his question by checking which plan his account is on. If it is Pro or Max, or the theater pays for Team, the higher limit applies to him. For Enterprise the wording is narrower, because Anthropic names seat-based Enterprise plans specifically. The five-hour limits still exist after this change; they are higher than they were.